# Two orderings in one analysis: gaps to fix and citations to check

A run of the reg-gap-analysis skill, from the AI Governance plugin in Anthropic's claude-for-legal repository, yields two ranked sets of work. This sequence traces both.

**First, extraction (Step 2).** Claude reads the regulation, guidance or summary and lists every substantive requirement in this shape:

```markdown
| # | Requirement | Citation | Category |
|---|---|---|---|
| 1 | [requirement] | [section] | [see categories below] |
```

The category is a type of obligation, such as transparency or human oversight.

**Next, ranking the gaps (Step 4).** Once requirements have been compared with current practice, four criteria sort the shortfalls. A hard deadline with teeth combines an effective date, active enforcement and real penalties. A prohibited practice takes first priority over process requirements, whatever its enforcement date. Effort-to-impact ratio recognizes that policy wording is cheap to change and human oversight on a deployed system is costly to add. Use case overlap lifts gaps affecting multiple registered use cases above those affecting one.

**Then, ranking the citations.** Citations that came from model knowledge carry one of three tags. Pinpoints (article numbers, annex references, subsection letters, paragraph numbers, standard-clause references) are marked `[verify-pinpoint]`; the skill rates them highest for fabrication risk and wants them always checked against a primary source. EU AI Act pinpoints go to the Official Journal text, because, according to the skill, article numbers shifted during consolidation. The `[verify]` tag covers delegated or implementing acts, regulator guidance, standards, enforcement actions, case holdings, thresholds, effective dates and phase-in provisions. Lowest in priority is `[settled]`, used for stable references such as GDPR Art. 22, Regulation (EU) 2024/1689 as the EU AI Act, or C.R.S. § 6-1-1701 et seq. as the Colorado AI Act. These still need verification before filing.